While prototyping a florist's delivery tracker on the Claude API, a developer hooked up everything within reach: order lookup, refunds, the email sender, and the full supplier database. The finished feature does one job. It reads a customer's uploaded order confirmation and reports where the bouquet is.

The extra connections should go before launch if the florist wants a non-promptable offering, one where the product enforces limits on what end customers can send or see. An uploaded file can carry hidden instructions, as can transcripts and web pages. Part of Anthropic's guardrail against them is to connect Claude to only the tools and data the task needs. For this tracker, that means keeping order lookup and delivery status, and disconnecting refunds, email and supplier records. The other part of the same guardrail is following Anthropic's guidance on indirect prompt injection.